Three teammates are prototyping a recipe-planning tool on Claude Managed Agents in Ruby. Each has pasted a personal key into the script, and every merge overwrites someone else's line.

The Anthropic Ruby SDK removes the need for that line. When the client is built with no arguments, it resolves credentials from the environment:

```ruby
require "anthropic"

client = Anthropic::Client.new
```

The no-argument form can draw on the `ANTHROPIC_API_KEY` environment variable, or the `ANTHROPIC_AUTH_TOKEN` environment variable, or a profile created by signing in with `ant auth login`, a command of the `ant` CLI. Each teammate sets up one of these on their own laptop, and the shared script stays identical for everyone. This default is the preferred form for local development, and keys should not be hardcoded. A team that chooses the CLI profile should know that, through at least gem 2.22.0, the Ruby client never renews an `ant auth login` sign-in.